**Setup for Anthropic's Claude customer support chatbot guide: what do I install?**

You need two things before starting: a Claude API key, exposed through the `ANTHROPIC_API_KEY` environment variable, and Python at version 3.10 or later. An older interpreter such as 3.9 falls below the stated requirement, so check your version first.

With those in place, install the three Python packages that the customer support agent guide requires:

```bash
pip install anthropic streamlit python-dotenv
```

That one command covers `anthropic`, `streamlit` and `python-dotenv`, the full list of required packages for following the car insurance chatbot example on Claude Platform.